**Q: Answers are better now, but users say the app feels slow. Our `/claude-api hillclimb` run was purely about quality. Where next?**

Run `/claude-api latency-optimize`. It fits this case: the hill-climb on your Claude-powered app had neither cost nor latency as its goal, and latency still matters.

The two workflows approach the app from different directions. Hill-climbing starts from the cases that fail the eval, while `/claude-api latency-optimize` starts from where the time goes. There's no need to build a new eval for it, since it uses the existing one to check that quality holds. If spending were the remaining concern instead, the counterpart would be `/claude-api cost-optimize`, which starts from where the money goes.